**sarek and atacseq options in the nextflow-development skill**

The nf-core sarek pipeline performs variant calling on WGS/WES (whole-genome or whole-exome sequencing) data, and the nextflow-development skill names two tools for it: haplotypecaller for germline calling and mutect2 for somatic calling. For the atacseq pipeline, which measures chromatin accessibility from ATAC-seq data, the skill offers a read_length of 50, 75, 100 or 150. The skill is part of the bio-research plugin in Anthropic's knowledge-work-plugins repository.